**`fallbacks: "default"` with async tools**

`fallbacks: "default"` is a server-side fallback setting in the Claude Messages API. In a request with the wait tool, a running result, or a late result, it makes the API skip fallback models that don't support async tools. The wait tool lets Claude wait on async calls, a running result marks a call as still running, and a late result answers an earlier call. If skipping leaves no fallback model for the refusal's category, the refusal stands.